# Runbook: a hillclimb results page on a machine that may lack `node` and `bun`

A hillclimb in the `claude-api` skill's eval workflow tries changes round by round and scores them. Use this runbook when the user asks for a results view that `report.html` does not offer.

**1. Choose the file.** Put one static, self-contained `.html` file in the flow directory (laid out as `.claude/hillclimb/<flow>/`) and keep its generator script beside it. A name such as `rounds.html` works. `report.html` belongs to the report builder and is never reused.

**2. Get per-case scores.** The route depends on the runtime:

| Runtime available | Action |
|---|---|
| `node` or `bun` | Run the builder before anything else, then read `trajectory/scores.tsv`, which it writes. |
| Neither | Compute the per-case scores from `results.jsonl`, the same way the builder does. |

**3. Compute everything else from files.** The split and the best variant come from `_state.json`. The remaining inputs are `results.jsonl`, `errors.jsonl` and `vN/change.*`. No figure is entered by hand, even one that was just visible on screen.

**4. Average in two stages.** A rep is one repeated attempt at a case. Take each case's mean over its status-ok reps, then the mean over cases. Suppose case A has ok scores of 1 and 1, and case B has a single ok score of 0. The case means are 1 and 0, which gives 0.5. Pooling the three attempts would give 0.67 and disagree with `report.html`.

**5. Explain the score.** At the top of the page, say what the score measures and whether higher or lower is better.